**Q: I've patched vulnerabilities before and broken something else in the process. Does Claude help Semgrep users avoid that?**

Semgrep says it does. In Anthropic's case study, Staff Engineer Bence Nagy said: "Claude provides additional detail on what developers need to check after implementing a fix and how to adapt other parts of their project." The guidance thus covers follow-up checks and changes elsewhere in the project, in addition to the fix itself. The case study credits Claude's contextual understanding with helping developers implement more comprehensive fixes, and says the approach prevents the common problem in which fixing a vulnerability breaks existing functionality. Nagy's remark gives no version number; Claude 3.7 Sonnet is the only Claude version the case study names.